**Q: My MCP server reads `ANTHROPIC_API_KEY` from the environment and worked fine until last week. Now auth fails when Claude Code launches it. The variable is still set in my shell. Our org just applied the HIPAA configuration. Related?**

Yes. With the HIPAA configuration applied (unified or earlier, on a Claude Enterprise organization), Claude Code strips the credentials it uses to reach Anthropic from the environment of the processes it starts. `ANTHROPIC_API_KEY` and `ANTHROPIC_AUTH_TOKEN` are examples of what gets removed.

The removal covers shell commands, hooks, and MCP servers. Your server therefore doesn't receive the key when Claude Code starts it and stops authenticating, and a hook that reads `ANTHROPIC_API_KEY` fails the same way.